Each solved task cost $1.19 USD, and 92.3% of 478 problems were solved, in a run that Anthropic made on its SWE-bench Pro coding subset on August 26, 2026. The model was Claude Fable 5.1 at its default effort, and no second run backs the number. Its neighbors in the same comparison have more repetition: Claude Sonnet 5.5 contributes two pooled runs at each of `medium` and `high`, and Claude Opus 5.5 two pooled runs at each of `low`, `medium` and `high`.